**Q: I route Claude's tool activity through its own handler in C#. On the beta Messages endpoint, is `TryPickToolUse` the only tool check I need?**

It covers just one of twelve. The `BetaContentBlock` union in the Anthropic C# SDK has 18 variants, each with a `TryPick*` method named after it, and these relate to tools:

- Calls: `ToolUse`, `ServerToolUse`
- Web results: `WebSearchToolResult`, `WebFetchToolResult`
- Code execution results: `CodeExecutionToolResult`, `BashCodeExecutionToolResult`, `TextEditorCodeExecutionToolResult`
- Other results: `AdvisorToolResult`, `ToolSearchToolResult`
- MCP (Model Context Protocol): `McpToolUse`, `McpToolResult`, `McpToolListing`

Append the variant name to `TryPick` to get the method, so `McpToolUse` is reached with `TryPickMcpToolUse`. The remaining six variants are `Text`, `Thinking`, `RedactedThinking`, `ContainerUpload`, `Compaction` and `Fallback`.